There is no way back once a company joins its staff-use Claude organization to the organization that serves its customers. Creating a new organization and linking an existing one both produce a permanent connection. From then on, portal changes require someone with admin rights in every linked organization. These conditions come with the internal-organization link in the Enterprise Frontier Safeguards (EFS) beta, set up in Anthropic's Verification Portal.